**`workflow_run.status_idle` marks a pause, not an end**

`workflow_run.status_idle` is sent to each open dynamic workflow run that wasn't already idle when a Claude Managed Agents (beta) session reaches its budget. All open runs pause at that point, and all of them stay open. The pause isn't a safe place to leave a run indefinitely. A run has a lifetime, 24 hours by default, which might keep passing during the pause, so a run that remains paused can end with `timeout_error`.